A program manager at a hydraulic components supplier cannot find which version of a print a customer wants priced. The customer has also written that "engineering mentioned a possible change to the port thread."

The `customer-inquiry-intake` skill in Anthropic's Claude for Manufacturing plugin treats the revision and a pending change as drawing facts. When neither the drawing nor the RFQ (request for quote) gives a revision, it becomes a row in the missing register, the list of fields nobody stated: "Drawing revision — the quote must state which revision it is priced to; should have come from the title block." The remark about the port thread is a missing-register row too. It is recorded as a risk to the revision being quoted, with the customer's words as the source. Both rows go into the questions for the customer.